**I just started using Claude Cowork, and I tend to shut my laptop and walk off in the middle of things. If I'm using the new remote sessions, the work keeps going without me, right?**

Yes, that's right. Anthropic's changelog entry of July 7, 2026 says that Claude Cowork sessions now run remotely, which means the work does not depend on your laptop staying open. In Anthropic's words: "Close your laptop and the work carries on."

Remote sessions were announced as a beta feature, together with Cowork's arrival on web and mobile. Anthropic described a rollout lasting several weeks, with the Max plan first and more plans following.